**Needs approval plus Manual: approving every tool use in Claude**

**Needs approval** and **Manual** together let a user approve each of Claude's uses of a connector tool personally. **Needs approval** is the tool's own permission, found under the connector's tool permissions, and it should be left at that value. **Manual** is the permission mode selected in the message box, and it applies to the whole conversation. The pair covers tools that Claude uses; an interactive connector's app can still use its own connector's tools without a prompt.